What goes in the first request, when no earlier response exists yet? The author of a travel itinerary planner hits this question while wiring up an explanation of prompt cache misses on the Claude API. Each request is supposed to point to the one before it, and the opening message of a trip has no predecessor.

Cache diagnostics handles this with `null`. The first turn opts in with no prior message to compare against:

```json
"diagnostics": {"previous_message_id": null}
```

Leaving the object out would be a mistake, because the API stores the fingerprint used for comparison only for requests that include it. From the second turn on, the planner sets `diagnostics.previous_message_id` to the `id` of the previous response. The value moves forward every turn: turn 2 sends the `id` from turn 1, and turn 3 sends the `id` from turn 2.